The `anthropic` crate is Anthropic's client library for calling the Claude API from Rust. It is added to a Cargo project with one command:

```sh
cargo add anthropic
```

The crate is in public beta. It is pre-release software under the Apache 2.0 license, and later versions may contain breaking changes that require updates to your code. The license covers the SDK itself, while use of the Claude API is governed by your agreement with Anthropic. Suggestions, bug reports and feature requests go to the issue tracker at https://github.com/anthropics/anthropic-sdk-rust/issues/new.